Warp allows users to choose their preferred models and coding agents for tasks. Olivia Johnston, Senior Product Marketer at Warp, said that for a lot of customers, providing the best place to build with agents "means giving them the flexibility to choose their favorite coding agent." She added: "They've invested in tooling and want help building automations, but they want to keep using what they already have."